A case that fails once, gets retried automatically, and then succeeds can show up as a pass in some eval setups. A developer comparing Claude configurations to find a cheaper one should look for this behavior in the harness and switch it off before believing any arm's numbers. The setting to disable is auto-retry scoring that passes on either attempt; while it stays on, the wiring of the search is unverified.